**Q: I thought the xlsx skill in claude-agent-sdk-demos recalculated formulas in pure Python. Is any other software involved?**

Other software is needed: formula recalculation requires LibreOffice. The Excel demo's `xlsx` skill recalculates formula values through its `recalc.py` script, which relies on LibreOffice and configures it automatically the first time it runs.

The skill tells Claude that it can assume LibreOffice is installed, and the agent's README lists LibreOffice among its prerequisites for this purpose. A call to the script looks like this:

```bash
python recalc.py output.xlsx
```